Claude Fable 5.1 checks replayed thinking blocks on the Claude API against the `system` text and tools under which they were minted. When a model switch leaves behind a change, such as a fallback banner that stays in `system` or a tool list that depends on which model answered last, its blocks arrive alongside different text. The first Claude Fable 5.1 turn after the change reports `system_rerendered`, `tool_set_changed` or `tool_schema_changed`. On a downgrade, the intervening turn on the older model reports only the model drop, meaning the blocks it could not read.